TaskOutput was a Claude Code tool that had been deprecated and was then removed in version 2.1.277. In its place, Claude uses the Read tool to open a background task's output file. Two controls stopped working with the removal: the `taskOutputMaxChars` setting and `TASK_MAX_OUTPUT_LENGTH` no longer have any effect in Claude Code from that version.